**Briefing for plugin authors and marketplace maintainers: Claude Code 2.1.325**

Four plugin changes in Claude Code 2.1.325 affect how plugins are pinned, unpacked, attributed and developed.

*Pinning.* A marketplace `ref` may now be the full ID of any commit on a branch or tag. This carries a compatibility warning: clients older than 2.1.325 cannot clone a pin of that kind, so a marketplace pinned to such a commit stops loading for them.

*Bundles.* MCP (Model Context Protocol) bundles shipped in plugins, the `.mcpb` and `.dxt` files, now unpack under the plugins directory. They previously went into `.mcpb-cache` inside the plugin's own folder. The move lets plugins in read-only folders load. A bundle that is fetched by URL downloads again once as a result.

*Ownership.* Plugins of a remote marketplace count as the organization's when managed settings declare them, enable them and list them in `prependPlugins` or `appendPlugins`. The same entry of the changelog deprecated `pluginDigests`, which Claude Code now ignores.

*Nested skills.* A plugin loaded with `--plugin-dir` may contain `.claude/skills` folders. Those folders no longer load from a session that was started in a directory above them. To use those skills, start Claude Code in the plugin folder itself.